The `workspace_id` filter on the API key list and the `group_type` query parameter both keep working as before on API version `2026-10-21` of Anthropic's Admin API. They are request inputs, and that version's removals apply to response fields. What disappears are the response fields sharing those names: API key responses return `scope` in place of `workspace_id`, and rate limit responses return `group.type` in place of `group_type`.

```bash
curl "https://api.anthropic.com/v1/organizations/api_keys?workspace_id=<workspace-id>" \
  -H "x-api-key: $ANTHROPIC_API_KEY" \
  -H "anthropic-version: 2026-10-21"
```